**Briefing: how much a supervisor agent takes on**

*Background.* Anthropic's guide "Building Effective AI Agents" uses a hypothetical marketing agency to show a hierarchical multi-agent system, one in which a central supervisor coordinates specialist agents. A marketing director agent turns a client's brief into a plan and assigns work to market research, creative design, copywriting and media planning agents. At the end it synthesizes their outputs, resolves any conflicts between their recommendations and prepares the integrated campaign proposal.

*Options for the supervisor's role.* The guide lists three implementation variations, which differ in how they trade coordination overhead against response quality. A full orchestration system gives the supervisor complete control over both user interactions and task execution. A routing-focused implementation has it specialize in delegation decisions and may let specialist agents take over communication with the user. A hybrid coordination approach brings the supervisor in selectively, depending on how complex the task is.

*Main risk.* For hierarchical systems, the key challenge identified by the guide is context management. An orchestrator may find that its context grows too complex for a single agent to handle effectively. The signs are context window overflow, degraded reasoning performance and coordination failures between agents.

*One mitigation.* Among its context management strategies, the guide advises considering how agent tools return data. Tools can include pagination, range selection, filtering and truncation, set with sensible defaults, and can cap their responses at a manageable size, such as around 25,000 tokens, to prevent context exhaustion.